**Q: I run an agent that sometimes hands a conversation from one Claude model to another. If Fable 5.1 produced some thinking along the way, can I pass that to whichever model picks up next?**

A: Not to just any model. With Claude Fable 5.1 and Claude Mythos 5.1, thinking blocks can be sent back only to the model that produced them or to a newer model. A thinking block is the piece of output that holds the model's thinking.

A block produced by Fable 5.1 can therefore go back to Fable 5.1 or to a newer model, but not to an older one such as its predecessor, Claude Fable 5. Both Fable 5.1 and Mythos 5.1 have always-on adaptive thinking, so check each handoff in your agent against this rule.